**So once I approve the wording in the Slack plugin's `draft-announcement` flow, the announcement gets posted to the channel for me?**

It doesn't get posted. The `draft-announcement` command, from the partner-built Slack plugin in anthropics/knowledge-work-plugins, saves the announcement as a draft. Its final step tells Claude to let you know that the draft is ready in Slack and that you can review and send it from the Slack client. Your approval leads to a saved draft, and the act of sending stays with you. Open Slack, look over the draft there, and send it when you are satisfied.